While tracing a billing error through many files, a senior developer worried that an AI assistant given that much code would overlook the one detail that mattered. Anthropic's case study on Sourcegraph addressed this concern for Cody, Sourcegraph's AI coding assistant. It said that Claude 3 Opus had near-perfect recall accuracy, and that Cody gave developers even better results with it because it could understand large amounts of code context without missing key information. Context here means the code supplied to the model along with a question, and recall is the model's ability to retrieve details from it. The case study named Cody Pro and Enterprise users as those who could take advantage of Claude 3 Opus, so a developer on either plan could use it for a question like hers.